**The decision point before running the nf-core pipeline**

The GEO/SRA acquisition guide in the nextflow-development skill of Anthropic's bio-research plugin places a decision point at Step 5, after the samplesheet has been generated and before the suggested nf-core command is run. Three things are reviewed and confirmed there: whether the suggested pipeline is correct, whether the genome reference is correct for the organism, and whether additional pipeline options are needed. Work then returns to the skill's main SKILL.md workflow at Step 1: Environment Check to proceed with pipeline execution.